When `/resume` is missing for Claude Code sessions saved on an SSH host, one possible cause is that Claude Desktop routes Amazon Bedrock requests through a proxy or gateway, which hides the command. Deployments with identity provider sign-in are ruled out for the same reason, as that sign-in depends on a proxy address. The direct route that resuming needs comes from two keys on the device: `inferenceBedrockBaseUrl`, left unset or naming Amazon's own Bedrock endpoint, and `inferenceProvider`, set to `bedrock` or `mantle`.